**Q: We've prototyped the "Content policy enforcement with Claude" pattern from the Claude Cookbook and now have a large backlog plus steady new traffic. What should we do about the extraction calls?**

Extraction, where Claude reads a submission and returns typed fields defined by your schema, is the one model call per piece of content, so it is the step to tune for scale. Two measures apply. First, place the extraction schema in a cached prompt prefix. Second, send backfills of existing content through the Batch API. Policy compilation needs no such treatment because it runs only once per policy change, and the rule engine that issues verdicts never calls a model.